Accenture called Anthropic's commerce agent blueprint, a repository of reference shopping and merchant agents for Claude, "a proven starting point that can help organizations accelerate deployment." In the same testimonial, the firm said that pairing the blueprint with its own retail and consumer goods expertise lets it help clients move from concept to production and realize value from agentic AI faster.